**Standard Webhooks: format and verification for organization events**

Standard Webhooks is the specification behind every delivery of organization webhooks, the Claude API beta that posts events about your organization to a URL you register. Each delivery comes with these headers:

- `webhook-id`
- `webhook-timestamp`
- `webhook-signature`

Because the format is standard, any Standard Webhooks library can perform the signature check, given the endpoint's signing secret. Treat the event as untrusted until that verification has been done.